**Giving one group write tools in the remote Microsoft 365 connector**

Suppose a single group should keep write tools in Claude Desktop on 3P while everyone else loses them. The administrator uses the device-management tool to send that group's devices a connector configuration with no blocks, and leaves lines like these on the remaining devices:

```json
"toolPolicy": {
  "outlook_send_mail": "blocked"
}
```

Those lines belong to the `m365` entry in `managedMcpServers`. The split is by device, so someone outside the group who uses an unblocked device can still take write actions if the scopes are approved for them in Microsoft Entra. An Entra control, such as per-user write scope grants, covers the account.